Claude Models on Google Cloud comes in two offerings, and their support for search results isn't the same. Search results are `search_result` content blocks that hold your own text with a source and title. The Anthropic managed offering lists the feature as available in the Messages API and in Managed Agents. The Google managed offering lists it for the Messages API alone. Every one of these listings applies to all models.